For speed and availability, the model processing behind Claude's responses may be sent to servers in other regions outside the United States. A Claude Enterprise organization is open to that routing whenever its US-only inference setting is off. The setting, found on usage-based Enterprise plans, is what determines whether the organization's processing can leave the US or must stay on US servers.